**Timeline: what happens to repository skills from session creation to the first matching task**

This sequence applies to Claude Managed Agents (beta, header `managed-agents-2026-04-01`). A skill is a directory holding a `SKILL.md` file of instructions. On Amazon Bedrock, agents get skills from folders instead of GitHub repositories.

**1. The request.** Python SDK code creates a session for an existing `agent` and `environment`, listing the repository under `resources`:

```python
session = client.beta.sessions.create(
    agent=agent.id,
    environment_id=environment.id,
    resources=[
        {
            "type": "github_repository",
            "url": "https://github.com/org/repo",
            "authorization_token": "ghp_your_github_token",
        },
    ],
)
```

Nothing in it is specific to skills; it is the standard way to mount a repository. With the optional `mount_path` left out, the default `/workspace/<repo-name>` applies, here `/workspace/repo`.

**2. The preconditions.** The sandbox must be a cloud sandbox, since self-hosted sandboxes have no support for GitHub repository resources. The agent also needs `read`, a tool in the agent toolset that is on by default. An agent with `read` switched off loads no repository skills.

**3. The checkout.** If the resource sets `checkout`, that branch or commit determines which skills exist. This request sets none, so the default branch is used.

**4. The scan.** The root `.claude/skills` directory is scanned once, as the session starts. Skills load without a review step, so the repository must be one you trust.

**5. The announcement.** For every skill found, the agent is given a name, a description, and a path inside the sandbox.

**6. The match.** When a task fits a skill, the agent reads that skill's `SKILL.md`, along with the scripts and resources shipped with it.

**7. Later pushes.** Commits that arrive while the session is running are not picked up. Starting a new session is the way to load the updated skills.